Code editing inside the terminal, multi-agent workflows, and an in-house agent tuned for complex coding tasks were the changes that marked Warp's shift in direction. The in-house agent is called Warp Agent. This work started in 2024, the year Warp began turning its flagship terminal into an agentic development environment.